**Case study: an old demo notebook meets `anthropic` Python SDK 1.x**

A team keeps `demo.ipynb` in its repository, written against an early 0.x release of the `anthropic` Python SDK. The notebook is in scope for the upgrade, and searching it shows what 1.x work it holds.

The oldest cell contains `completions.create`, `HUMAN_PROMPT`, `AI_PROMPT` and `max_tokens_to_sample`. All four point to the Text Completions API, which 1.x dropped, so the cell cannot survive unchanged.

A second cell defines a settings dict with `"temperature"` and `"top_p"` keys and passes it into an SDK call. Those two, together with `top_k`, are sampling parameters removed in 1.x, and they count whether they appear as quoted keys or as keyword arguments. A plotting cell with a `temperature` column never reaches the SDK and is skipped.

A debugging cell uses `with_raw_response`, the marker of a raw-response call site, and annotates the result as `LegacyAPIResponse`. That class no longer exists in 1.x; a search for `_legacy_response` would find imports of it too.

The final cell constructs `AnthropicBedrock(`. Bedrock clients, including `AsyncAnthropicBedrock(`, may be relying on the old region fallback, so this one is reviewed.

Since a notebook is a JSON document, each fix is made inside the cell's source strings. The install line is one of them, and its inner quotes need escaping for the JSON to stay valid:

```json
"source": [
  "%pip install \"anthropic>=1,<2\"\n"
]
```